**Q: New to connectors. What do I actually have to do to get Claude working with my Roam Research notes?**

There are three steps. First, add the Roam Research connector, which is listed in the Claude marketplace on claude.com with an "Add to Claude" link. Second, sign in to Roam. Third, pick which graph or graphs Claude should use, which can be a single one or several. The connector then lets Claude work directly with the Roam graphs that you selected, including reading, searching and writing in them.